**Requirements for Claude Code Desktop WSL sessions**

WSL sessions, which run a Claude Code Desktop Code tab session inside a Linux distribution on Windows, have three requirements:

* Windows 10 or 11 with WSL 2. WSL 1 isn't supported.
* At least one installed distribution, for example Ubuntu.
* `git` installed inside the distribution.

The location of `git` matters, because the requirement is for a copy within the distribution, where the session executes git.